**For MCP `prompts/get`, I only need to send the prompt name, right?**

The name alone isn't enough in MCP (Model Context Protocol) version 2026-07-28. The parameter type for `prompts/get`, `GetPromptRequestParams`, has two required fields. One is `name`, a string giving the name of the prompt or prompt template. The other is `_meta`, a `RequestMetaObject`, so params that contain only `name` don't match the schema.

Three more fields are optional: `arguments`, `inputResponses` and `requestState`. In the definition below, a question mark after a field marks it as one you can omit.

```ts
interface GetPromptRequestParams {
  _meta: RequestMetaObject;
  inputResponses?: InputResponses;
  requestState?: string;
  name: string;
  arguments?: { [key: string]: string };
}
```